To show each shop how much it has used, a product-description generator for online stores keeps its own token counter in a database. The counter drifts whenever a worker crashes. Some shops pay for Claude usage from their own Claude organization, and the vendor covers the rest.

The Usage and Cost Analytics API lets the vendor's back end read usage for each user profile, which represents a customer under Linked billing in Claude Platform OAuth (a Beta Service). It counts requests the same way as the User profiles page in the Claude Console: the requests that the vendor pays for and those that the customer pays for are both included.

The vendor calls the usage endpoint or the cost endpoint with an Admin API credential, groups by `user_profile_id` alone and omits `time_bucket_width`. Each shop with usage in the time range gets one row, whoever paid.